**Q: Where would I find documentation on how @claude talks to BigQuery? Is it all one big integrations plugin?**

It is split up by service. Anthropic's claude-tag-plugins repository on GitHub holds plugins for @claude that connect the agent to common SaaS services, and each service is its own plugin, so a workspace can connect exactly the services it uses. BigQuery has a plugin named `bigquery`, which covers running SQL, listing datasets and tables, fetching schemas and managing jobs. That plugin includes a skill called `bigquery-api`. The skill's reference file, `api.md`, documents the endpoints of the BigQuery REST API. Its path in the repository is `bigquery/skills/bigquery-api/references/api.md`.